Bun's port from Zig to Rust, done with Claude Code, changed both binary size and speed, according to Anthropic's July 2026 report. The binary was 19% smaller on Linux and Windows. Cross-language optimization made the new code 2–5% faster across HTTP serving and real-world workloads like `next build` and `tsc`.